An operations director wants evidence that an agent can take assignments from a team's task board and return finished work, rather than only answering in a chat window. Notion is a production example from Anthropic.

Notion runs its Custom Agents on Claude Managed Agents, Anthropic's suite of APIs for building and deploying production-grade agents. Teams assign work to Claude straight from a task board. Claude picks up the docs, meeting notes, and connected data around each task, and the finished code, decks, and sites land back in the workspace for review. Dozens of tasks run in parallel.

On time saved, Notion's team has described an early prototype turning roughly twelve hours of work into twenty minutes.